Industry Transaction Summaries is one of the skills in the S&P Global Plugin. Drawing on S&P Capital IQ transaction data, it summarizes recent M&A and deal activity within a sector or for a specific company. The plugin's README calls it useful for market mapping, pitch preparation and competitive intelligence, and gives the example prompt "Summarize recent transactions in the data infrastructure space". An S&P Global LLM-ready API subscription is required.